**Q: It's called a "scheduled" task, so I have to give it a time or cadence, right? I only want Claude Code to run when something happens.**

Despite the name, a Claude Code cloud scheduled task (formerly a routine) doesn't need a schedule. The schedule is only one of three trigger types, and you can leave it off.

A task with only an API trigger runs when you call its endpoint, which means sending an HTTP POST with a bearer token. A task with only a GitHub trigger runs when a matching repository event occurs, such as a pull request or a release. Either setup gives you event-driven runs with no cadence. Cloud scheduled tasks in Claude Code are in research preview, so details may change.